**Keeping Claude Code's context focused with layered skills**

To keep Claude Code's context focused without giving up depth, a skill can be split so that only part of it is present at any time. Short metadata with strong trigger wording stays loaded permanently. An essential API reference of about 1,500-2,000 words, the core SKILL.md, arrives only once the skill triggers. Longer guides, patterns and working code wait in references and examples until they are needed. Every skill in Anthropic's Plugin Development Toolkit, the plugin-dev plugin, is built this way, and its README, which states that goal, calls the scheme progressive disclosure.